To read an existing Claude Managed Agents `agent` from a Terraform configuration, you need only that agent's unique identifier. Pass it as a String in the `agent_id` argument, which is the one argument that must be set. The data source that accepts it is `anthropic_beta_agent`, part of the public beta Anthropic Terraform provider whose source address is `anthropics/anthropic`.

```hcl
data "anthropic_beta_agent" "lookup" {
  agent_id = var.agent_id
}
```